`offline_access` is a scope that has the `ant` CLI renew a developer's terminal login token for a self-hosted Claude Managed Agents server. It is added to `login_scopes` in the issuer entry, the identity provider's entry under `auth.issuers` in the settings file:

```yaml
login_scopes: [openid, cma-server.access, offline_access]
```

Without that scope, a developer whose token has expired runs `cma-server-admin login` again.